An engineering manager's team takes part in the Anthropic SDK for Rust project on GitHub, and one of her developers has a habit of posting harsh remarks. She wants to explain to him what could happen if he breaks the project's rules, and he replies by asking whether the people running the project answer to those rules too.

The Code of Conduct in anthropics/anthropic-sdk-rust addresses both points under enforcement. Participants who violate it may be warned, temporarily banned, or permanently removed from project participation. The project maintainers determine which consequence applies.

His question has a direct answer as well: "Maintainers who do not follow or enforce this Code of Conduct may face the same consequences." A maintainer can thus face a warning, a temporary ban, or permanent removal for breaking the rules, and also for failing to enforce them.